Every Monday, a customer support lead writes a status update, prepares for two meetings, catches up on what happened over the weekend and sorts the incoming queue. None of these chores is big enough to justify buying dedicated software, yet together they eat the morning.

Anthropic's Claude Cowork product guide points to exactly this kind of work. It says Claude Cowork, a version of Claude that uses the user's files and connected work apps to run multi-step tasks, brings a shorter distance between "I need to do this" and "it's done." The guide says this holds especially for recurring work that never quite justifies its own tool, and it lists weekly updates, meeting prep, catch-ups and triage. Those four items match the support lead's Monday routine.